`display_name` is the name of an RBAC (role-based access control) Role as returned by the `anthropic_rbac_roles` data source in the Anthropic Terraform provider. For a built-in role, the value is Anthropic's name for the access that the role grants. Anthropic may change this name, so anything that needs a lasting reference to a role should store the role's `id` instead.

```hcl
data "anthropic_rbac_roles" "all" {}

output "role_names" {
  value = [for r in data.anthropic_rbac_roles.all.items : r.display_name]
}
```